Claude Tag is Claude working as a teammate in Slack. A Claude Tag Bundle is a named set of access that Claude can use in a Slack channel or workspace, with connectors and repositories as examples of what it can include. The Claude Tag API has its own Enterprise Admin API key scopes for reading and changing Bundles.